**Could you give me the complete list of places where Claude's memory tool runs, and flag any that get a reduced version?**

There are seven, and none is listed with reduced support:

- Claude API
- Amazon Bedrock
- Amazon Bedrock (bedrock-runtime)
- Claude Platform on AWS
- Claude Models on Google Cloud (Anthropic managed)
- Claude Models on Google Cloud (Google managed)
- Microsoft Foundry

Each of these platforms has the same entry: the memory tool is Available through the Messages API for all models. The tool itself lets Claude store information in files and retrieve it in later conversations. Your application executes the file operations and owns the storage, since the tool works client-side on whichever of the seven platforms you call.